# Naming agents, tools, and MCP servers when traces are exported

The name that you give a tool, the description that you write for an agent, and the name of an MCP server can all reach your observability platform through Claude API OpenTelemetry spans, even if you never enabled prompt capture. They travel with the identifiers, token counts, status, and timing that spans carry by default. Write those names and descriptions knowing that trace viewers can read them. The default content mode behind this behavior is Metadata only, or `metadata_only` in the Anthropic SDK.